**Keeping unauthenticated calls away from a Python upload tool**

A call that carries no token reaches the tool if two objects are removed from Anthropic's Python server sample for Claude file uploads, which was run on `mcp` 2.3.0 with the experimental `io.modelcontextprotocol/files` MCP extension. One object verifies tokens and is named `TOKEN_VERIFIER`. The other records two addresses: the connector's own address as `resource_server_url`, and the authorization server's URL as `issuer_url`. That second object is an SDK `AuthSettings`, which you define under the name `AUTH`. Both must stay in the server.